The Yardi Deal Manager plugin for Claude includes two proposal tools, `dm_proposals_get_proposals` and `dm_proposals_get_proposal_comparison`. Alongside them, its marketplace listing names one tool for tenants, `dm_tenant_get_tenants`, one for pending tasks, `dm_pendingtask_get_pending_tasks`, and one for object details, `dm_object_get_object_detail`. Together these five account for part of the plugin's 14 listed tools.